Users of a pattern-drafting helper for home sewing tend to ask a follow-up such as "now make the sleeves longer". The developer noticed that these five-word messages registered thousands of input tokens, more than the earlier question and reply seemed to justify.

The extra input is earlier thinking, the reasoning Claude did before its previous reply. On a model that keeps earlier thinking blocks, such as Claude Opus 5.5, thinking is paid for again. If turn one had a 2,000-token prompt, 3,000 tokens of thinking and a 500-token answer, the 3,000 tokens were billed as output then. On turn two they return as input, alongside the prompt and the answer.

Prompt caching on the Claude API addresses this: it bills earlier turns, thinking included, at the cache read rate, which differs by model. The thinking settings must stay the same for the cache to keep matching.